**Letting a script change spend limits on a Claude apps gateway**

*Terraform needs to create and remove spend caps on our Claude apps gateway. What credential?*

Give it an entry in `write_keys`, an optional array of `{id, key}` pairs in the `admin` block of `gateway.yaml`:

```yaml
admin:
  write_keys:
    - { id: terraform, key: "${GATEWAY_ADMIN_WRITE_KEY_TF}" }
```

Terraform then sends the key value in the `x-api-key` header. Any request whose header matches a write key can list, set, and delete spend limits. Two rules apply to the entries. Each key value needs at least 32 characters. Each `id` has to be unique across both `write_keys` and `read_keys`, the read-only counterpart, so you can't reuse `terraform` as the name of a read key.